**Learning a tool's limits only through errors**

An agent that is told nothing about what a tool can and cannot do finds the limits by calling it and failing. One agent said so directly: advance knowledge of the unsupported functions would have been helpful, and the tool offered no account of its capabilities or limitations. The missing piece was the tool description of the sample `calculator`. This remark is in the Feedback field of the sample report from the Claude Cookbook's "Tool evaluation" Python notebook, published September 10, 2025, whose code selects `claude-sonnet-4-6`.